The opt-in rule of the `Workflow` tool limits when multiagent fan-out may happen in Anthropic's Python orchestration mode example for the Claude API. `Workflow` is the custom tool that runs subtasks as parallel agents, and orchestration mode is a session-level switch announced through mid-conversation system messages, on models and platforms that support them. The rule gives `claude-opus-5-6` two triggers: an explicit user request for a workflow, or a system message confirming the mode is on. It is written into the tool's description:

```python
"Opt-in: only use this tool when the user explicitly asks for a workflow, or when a "
"system message confirms that orchestration mode is on.\n\n"
```